**Q: Reviewing a teammate's Claude Tag API script, I see nothing that says which org it touches. How do I know where its changes land?**

Look at the key. Every Claude Tag API request acts on the organization that the key belongs to, and no request names an organization, so the script isn't missing anything. If it reads its key from `ANTHROPIC_API_KEY`, the value of that variable at run time determines which organization is read or changed.

The key is an Enterprise Admin API key, and it must belong to your Claude Enterprise organization as a whole. An `anthropic-workspace-id` header wouldn't narrow or redirect the request either, because this API ignores it. The Claude Tag API is in beta and limited to Claude Enterprise organizations.